**Q: I've uploaded a handful of documents through the Claude API and lost track of what's there. Is there a call that shows me everything?**

Yes. The Claude API's beta Files API has a List Files endpoint, `GET /v1/files`. It returns file metadata rather than file contents: the response has a `data` array of `BetaFileMetadata` objects, each describing one file by its ID, original filename, MIME type, size and creation time. The list is paginated, so one response may not cover everything. Next to `data` is a `next_page` cursor, which you send back as `?page=` to get the following batch. When `next_page` is null, no more results remain.

```bash
curl https://api.anthropic.com/v1/files \
    -H 'anthropic-version: 2026-10-21' \
    -H "Authorization: Bearer $ANTHROPIC_API_KEY"
```